**Q: How would a web-scraping agent tell Claude Opus 5.5 "cite the URL" after each tool run without the repeats piling up on the bill?**

Use turn-scoped reminders in the Claude API: system messages with `clear_at`, under the beta `mid-conversation-system-clear-at-2026-08-21` (same models and platforms as mid-conversation system messages).

```json
{"role": "system", "content": "Cite the URL for each claim.", "clear_at": "next_user_message"}
```

Append a new copy after each message carrying `tool_result` blocks, and keep the older copies in place. Each one renders for a single turn. After that it is cleared: it costs no input tokens, yet it still counts as part of the prefix. If you move the agent to Claude Sonnet 5.5, do not send the reminder after every tool result, because that model can ignore it.